Giving up too early cuts off a job that was about to succeed, and never giving up leaves calls marked `"running"` for good. An application on the Claude Messages API avoids both by picking a duration that exceeds what its slowest tool needs, then ending the unfinished calls once that time has gone by. The platform doesn't supply the number. This application-defined wait limit applies to async tools, whose slow calls get their results in later messages, during the period after Claude has ended its turn with calls still running.